**How often should my SIEM job poll for Security posture activities, and can I skip dedup to keep it simple?**

Poll the Compliance API Activity Feed as often as your alerts need. Every 5 minutes is one example, not a fixed rule. Whatever the interval, each run should re-read a fixed look-back window of 4 hours, because these activities can become queryable late, with a `created_at` that is already in the past.

You can't skip deduplication. Consecutive runs overlap by design: with a 5-minute schedule, nearly all of each 4-hour window was also covered by the previous run. Deduplicate on the activity's `id`. Keep a set of the IDs you've stored, and drop any activity whose `id` is already in it before it reaches your security information and event management (SIEM) system.